Anyone reviewing data handling for Claude Managed Agents memory stores (beta, persistent memory across sessions) needs both the status and its scope. For HIPAA the status is not eligible. For zero data retention (ZDR) it is also not eligible, with self-hosted Managed Agents under Legacy ZDR as the exception. The scope is three applicable endpoints:

* `/v1/environments`
* `/v1/sessions`
* `/v1/agents`